Where the blocked content lives decides how a Cowork user in a Claude Enterprise organization recovers from a policy denial issued by the organization's security server through Inference hooks. Text in the most recent message can be fixed by editing that message, though any attached files go out again with the edit. Using **Restart from here** changes nothing in the message, which is sent again in full. For content inside a file, or further back in the conversation, the option to pick is **New task**.